`tools/call` is an example of an era-ambiguous method in the Model Context Protocol (MCP), one that a legacy server can process under its own legacy semantics. Some legacy servers do not validate that a request arrives after the `initialize` handshake. If a stdio client that supports only modern, per-request-metadata versions skips the `server/discover` probe, such a server would handle its `tools/call` the legacy way. Specification 2026-07-28 therefore marks probing as RECOMMENDED, since it produces a deterministic failure instead.